Weeks ago, an office manager clicked through a setup prompt in Claude Desktop on her Mac, and now she wants to change which keys bring up Claude. A colleague's directions don't match what she sees on screen. The shortcuts belong to quick entry, the feature that opens Claude from any app, and their location depends on which Settings layout the app shows.

She opens Claude Desktop and goes to **Settings > Desktop app**. In the older Settings layout, the same options are in **Settings > System**, under **This computer**. Two controls live there: **Quick access shortcut**, for opening the text box, and **Voice shortcut**, for dictation on macOS 14 or later. She can customize either one, or turn off the quick access shortcut, the voice shortcut, or both at any time.